`workflow_run.created` opens the event sequence of a successful workflow run in Claude Managed Agents (beta), where a run is the execution of a program that the agent wrote to run many agents. A typical sequence is:

1. `workflow_run.created`, followed by `workflow_run.status_running`.
2. Phase events, plus a `session.thread_created` with the run's `workflow_run_id` for each thread the run creates.
3. `workflow_run.status_ended` with `result: {"type": "completed"}`.
4. The agent's answer, and `session.status_idle` with `end_turn`.